Does the machine running your service hand it a signed token stating what the workload is? The answer settles how that service authenticates to the Claude API. A yes means it can call Claude with short-lived tokens through Workload Identity Federation (WIF). A no means you create a secret and send it on every request, which is a Developer API key.